**Our retry logic resends the same outcome with a higher `max_iterations` whenever the result is `failed`. Reasonable?**

That treats `failed` as a shortage of attempts, which is a different case. In Claude Managed Agents (beta), hitting the iteration cap has its own result, `max_iterations_reached`. A `span.outcome_evaluation_end` event with `result: "failed"` means that the rubric, the criteria the grader scores against, fundamentally doesn't match the task. The typical example is a `description` and a `rubric` that contradict each other, such as a description asking for a one-page summary while the rubric requires ten pages.

The session goes `idle` after `failed`. Read the event's `explanation`, compare the two fields of your `user.define_outcome` event, and fix the mismatch before you send a new outcome.